Working from a laptop, an independent consultant named Ravi wanted to launch a review of his work himself, from his coding tool, and have it carried out in the cloud.

Ultrareview matches that wish. It is a review that you start from Claude Code and that runs in a cloud sandbox. Its sign-in condition matters: Ultrareview requires signing in with a claude.ai account, so Ravi signs in with his and checks Ultrareview's availability before relying on it.

Two neighboring options differ in where they run and what triggers them. The `/code-review` command, open to anyone on any plan, is run on a branch and works in the Claude Code session itself. Code Review is started by GitHub pull request activity or an `@claude review` comment, runs on Anthropic infrastructure, and needs a Team or Enterprise organization.